An Enterprise organization that wants only certain groups making animations in Claude can restrict access with custom roles, an option for owners on Enterprise plans. The organization-wide on/off switch exists on both Team and Enterprise, and Owners and Primary Owners find it at claude.ai/admin-settings/artifacts, shown as Organization settings > Artifacts. These controls govern Claude Motion, a beta that starts enabled on Team and disabled on Enterprise.